**Three possible answers when you delete an EFS bucket's record**

Success on the spot, a refusal, or a 400 error on the first call: these are the outcomes of asking the Admin API to delete an External Storage, the record Anthropic holds for your Amazon S3 bucket under Enterprise Frontier Safeguards (EFS, in beta). The immediate delete goes with the statuses `pending_configuration` and `available`. The refusal goes with `active`. The 400 error, which carries `external_storage_in_use`, is what a bucket with the status `draining` produces.